Reviewers at a fan-fiction writing site will read cases from the company's Google Cloud Storage bucket. The developer's draft Python script for the Claude workspace sets only `safeguards_storage`, the field for Sealed Safety Data.

In Enterprise Frontier Safeguards (EFS, in beta), Transcripts and Safety Cases have their own Admin API field, `inference_data_privacy.transcripts_storage`. It matches **Safety Case and Transcript storage** in the Claude Console. Set it to type `external` in the same attach request, with the same `id` of the External Storage, which is Anthropic's record of the bucket:

```python
client = anthropic.Anthropic()
storage_id = "estrg_01SDCCSbTxrXDpWc1phhtcfK"

client.beta.organization.workspaces.update(
    "wrkspc_01AbCdEfGhJkLmNpQrStUvWx",
    inference_data_privacy={
        "safeguards_storage": {"type": "external", "external_storage_id": storage_id},
        "transcripts_storage": {"type": "external", "external_storage_id": storage_id},
        "human_review": {"type": "disabled"},
    },
    betas=["efs-2026-10-01"],
)
```

The `human_review` entry is there because an attach alone doesn't turn Anthropic Human Review off.